`client.messages.create` in the Anthropic Python SDK continues a tool call with thinking when it is called a second time with the same `model`, `thinking` and `tools`. Its `messages` list holds the original user message, the assistant's unchanged content, and the tool results. Below, `response` is the first reply from Claude Opus 5.6 and `weather_tool` is the tool definition sent in the first request.

```python
tool_results = [
    {"type": "tool_result", "tool_use_id": block.id, "content": "Current temperature: 72°F"}
    for block in response.content
    if block.type == "tool_use"
]

continuation = client.messages.create(
    model="claude-opus-5-6",
    max_tokens=16000,
    thinking={"type": "adaptive", "display": "summarized"},
    tools=[weather_tool],
    messages=[
        {"role": "user", "content": "What's the weather in Paris?"},
        {"role": "assistant", "content": response.content},
        {"role": "user", "content": tool_results},
    ],
)
```